Claude Tag is the replacement for the earlier per-user Claude in Slack app, and that includes Claude Code in Slack. The replacement happens in place. An organization that used the earlier app keeps its existing Slack app and the `@Claude` handle, and no data migrates. Two things are different afterward: who Claude acts as, and who sets it up.